An all-round assistant built on Claude Managed Agents should start without web tools, since an open-ended brief names no specific need for them. A job that says it must read a URL justifies `web_fetch`, and one that must find pages justifies `web_search`, in which case that tool is set to `enabled: true`. Otherwise both are listed as disabled, explicitly and without relying on the API default, in the `configs` of `agent_toolset_20260401`:

```yaml
configs: [{name: web_fetch, enabled: false}, {name: web_search, enabled: false}]
```